**When a local Code session stops asking about a private-network site**

Suppose Claude is working on `wiki` in the built-in browser during a Code session that runs on the device. That single-label name qualifies for fewer questions, as does a private IPv4 address or a name with an ending for local networks, for example `.internal`, `.intranet`, `.lan`, or `.local`. From version 19.28495.1 of Claude Desktop on third-party (3P), and as long as `mcpPersistentAlwaysAllowEnabled` isn't `false`, the per-action questions for such an address end in two cases: when the session is in bypass permissions mode, or after the user selects **Allow for this session**.